Say you want a footer badge labeled `PROJ-1234` that opens `https://issues.example.com/browse/PROJ-1234` once that issue key shows up in a Claude Code tool result or in a reply from Claude. A regex captures the key in a named group called `key`, and the `{key}` placeholder inserts it into both the URL and the label. The rule goes in the `footerLinksRegexes` setting, whose scope is user or managed settings:

```json
{"footerLinksRegexes": [{"type": "regex", "pattern": "\\b(?<key>PROJ-\\d+)\\b", "url": "https://issues.example.com/browse/{key}", "label": "{key}"}]}
```